**Troubleshooting the Computer Toolset Quickstart**

These questions concern the example driver in the Computer Toolset Quickstart (anthropics/claude-quickstarts), the code that carries out Claude's desktop tool calls over VNC.

**Why is an action repeated after it already worked?**
Check whether the server is `x11vnc`, started with `x11vnc -display :0 -nopw -localhost -forever`. It is compatible, but it polls the screen, so an image captured just after an input may predate that input. The README notes that the model, which is `claude-sonnet-5-5` unless configured otherwise, then tries the action again or asks for another screenshot.

**Why did `shift+a` produce a lowercase letter?**
The driver leaves out letters under a held shift, so `shift+a` types `a`. The `key` tool does take names such as `Return` or `Page_Up`, single characters, and chords such as `ctrl+s`.

**Where does a click land when it has no coordinate?**
It lands wherever the pointer last was. If the click's `text` contains a modifier chord, that chord stays held for the click.

**Why do all screenshots now fail?**
The VNC server has probably stopped answering. The driver waits 10 seconds for a screenshot and then fails, and each subsequent screenshot fails as well. Build a new driver to reconnect.

**Is there a limit on pauses?**
No. The `wait` tool is unbounded and sleeps for whatever duration the model asks.

**How do I change the server or the model?**
Three environment variables control this. `VNC_HOST` names the server's host and defaults to `127.0.0.1`. `VNC_PORT` sets the port and defaults to `5900`. `MODEL` selects the model and defaults to `claude-sonnet-5-5`.